# Worked example: a Claude Code Action workflow that uses a custom GitHub App

Suppose a maintainer has created a custom GitHub App, downloaded its private key as a `.pem` file and installed the app on a repository. The remaining work is to store the credentials and connect them to the Claude Code Action.

Each credential becomes a repository secret. The maintainer opens the repository's Settings, chooses "Secrets and variables" → "Actions", clicks "New repository secret", enters a name and a value, and clicks "Add secret". The app needs two such entries: `APP_PRIVATE_KEY`, containing the contents of the `.pem` file, and `APP_ID`, containing the ID shown in the app settings. This workflow also reads a third secret, `ANTHROPIC_API_KEY`.

```yaml
name: Claude with Custom App
on:
  issue_comment:
    types: [created]

jobs:
  claude-response:
    runs-on: ubuntu-latest
    steps:
      - name: Generate GitHub App token
        id: app-token
        uses: actions/create-github-app-token@v1
        with:
          app-id: ${{ secrets.APP_ID }}
          private-key: ${{ secrets.APP_PRIVATE_KEY }}

      - uses: anthropics/claude-code-action@v1
        with:
          anthropic_api_key: ${{ secrets.ANTHROPIC_API_KEY }}
          github_token: ${{ steps.app-token.outputs.token }}
```

The first step runs `actions/create-github-app-token@v1`, which takes the two app secrets and generates a token. Because the step carries `id: app-token`, the second step can read the result as `steps.app-token.outputs.token` and pass it to `anthropics/claude-code-action@v1` through the `github_token` input.

No key appears as literal text in this file. The action's setup guide warns never to commit API keys directly to a repository and always to use GitHub Actions secrets. Writing `anthropic_api_key: "sk-ant-..."` in place of the `secrets` reference would expose the key.